**How Claude comes to change data in another application**

Claude's reach into an outside application can go beyond reading. With the right tools it can also create records, alter or delete data, and act on behalf of the person using it. One source of such tools is a remote MCP (Model Context Protocol) server that isn't in the Connectors Directory. Entered by URL, that server becomes a custom connector, which connects Claude to a service that is unverified.